**Decision Guide: Is This Event an Unanticipated Problem?**

This guide follows Section 8.4 of protocols drafted by the clinical-trial-protocol skill in Anthropic's anthropics/healthcare repository. It sorts events in or out of the category of unanticipated problems (UPs) involving risks to participants or others.

**A participant was seriously harmed.** When the event is an individual serious adverse event (SAE) that was expected and fits the known risks, the skill treats it as just an SAE. A single serious injury that was not anticipated appears among the skill's UP examples, as does a cluster of similar adverse events suggesting increased risk.

**The protocol was not followed.** A deviation that raises risk to participants is a listed example. A deviation with no increase in risk and no effect on participant rights is not a UP.

**Something went wrong in study conduct.** The listed examples here are a breach of confidentiality, a lost study drug or device, a consent-process error affecting a participant's rights or welfare, and a participant complaint about research conduct that raises safety concerns.

**The event qualifies.** Three reporting lines apply:

| Recipient | Rule |
|---|---|
| Sponsor | Within 24 hours |
| Institutional review board (IRB) | Within the timeframe the IRB specifies, typically 5-10 days |
| FDA | The sponsor determines whether a report is required |

The written record then describes the problem, analyzes how it meets the UP criteria, lists what was done to prevent it from recurring, states its impact on the research and the participants, and notes the protocol amendments or corrective actions that were implemented.